**`validate_repository` and `validate_archive`: how much a pass covers**

`validate_repository` and `validate_archive` are the two marketplace validation endpoints of the Plugins API, which is available to Claude Enterprise organizations only. Each reports what synchronizing the marketplace content would do, but only up to a point. They apply the content checks that a synchronization begins with, and they never run the content scan. A plugin missing from the report's `plugin_errors` list can therefore still fail or be skipped when the marketplace synchronizes. Files that the scan is unable to check are one example, since validation raises no error for them.